# How to bring Claude Code and Cowork under the BAA on Claude Enterprise

These steps are for the Primary Owner of a Claude Enterprise organization. A standard Enterprise plan has no Business Associate Agreement (BAA) coverage until the Primary Owner completes the first two.

1. Open the organization settings, find "Data and privacy," and activate HIPAA compliance.
2. Accept Anthropic's BAA, which is offered directly as part of that activation.
3. Apply the HIPAA configuration to both Claude Code (local mode) and Claude Cowork (local mode). This is an additional action, and neither product is covered without it. Local mode means a session running on a member's own computer: Claude Code in the terminal, Claude Code in the Code tab of Claude Desktop, or Cowork in Claude Desktop.

**What step 3 adds.** Cowork in Claude Desktop becomes an Eligible Service, meaning a service the BAA covers, under versions of the BAA accepted after 12/2/25. An organization that skips the step can still use Cowork in Claude Desktop, but without coverage. Members also gain the use of Covered Models, the models that require 30-day data retention, in both products under the BAA. One exception remains: while the organization has zero data retention (ZDR) for Claude Code, Claude Code can't use Covered Models unless Anthropic has expressly authorized it for that organization.

**What step 3 removes.** Cowork in the cloud and Dispatch stop being available once the configuration is applied. Without the configuration, both can be used, although the BAA does not cover either one.